**Walkthrough: tracing Claude Managed Agents cost to sessions**

A platform team wants to know which Claude Managed Agents sessions cost the most. The Claude API's Get Cost By Dimension endpoint answers this. It is in beta, needs a `read:analytics` or Admin API key, and returns a 400 error to organizations with HIPAA readiness enabled.

```bash
curl -G https://api.anthropic.com/v1/organizations/analytics/cost \
    -H 'anthropic-version: 2026-10-21' \
    -H 'anthropic-beta: analytics-usage-cost-2026-08-24' \
    -H "Authorization: Bearer $ANTHROPIC_API_KEY" \
    -d 'starting_at=2026-09-01T00:00:00Z' \
    -d 'group_by[]=session_id' \
    -d 'group_by[]=environment_id' \
    -d 'group_by[]=deployment_id' \
    -d 'group_by[]=model' \
    -d 'group_by[]=cost_type'
```

Because all three Managed Agents fields are grouped, each row names the session that incurred the usage, the environment it ran in, and the deployment that started it. Usage outside a managed session has null in all three. A row with a `session_id` and a null `deployment_id` is a session that no deployment started.

`model` shows a name such as `claude-opus-5-5`, usable later in the `models[]` filter. It can be null for cost not attributed to a specific model, such as code execution or some flat fees.

`cost_type` separates `tokens`, `session_usage`, `code_execution` and `web_search`, and is null when the response gives the combined total. Adding `token_type` splits only the `tokens` rows, into `cache_creation.ephemeral_1h_input_tokens`, `cache_creation.ephemeral_5m_input_tokens`, `cache_read_input_tokens`, `output_tokens` and `uncached_input_tokens`; other components keep it null.

No `time_bucket_width` was sent, so every row's inclusive `starting_at` is the requested start rounded down to the hour, given as an RFC 3339 UTC timestamp. With a bucket width, it would mark the start of each row's bucket.

If `has_more` is true, the team repeats the call with the `next_page` value in the `page` parameter and everything else unchanged.